**Which MCP server URLs go through a tunnel**

Routing through an Anthropic tunnel depends on the host in an MCP (Model Context Protocol) server URL. If that host is a subdomain of the tunnel's hostname, the URL is routed through the tunnel. Anthropic assigns the hostname. A Terraform configuration using the public beta Anthropic Terraform provider can look it up as the read-only `domain` attribute of each tunnel in the `items` list of `anthropic_beta_tunnels`.

```hcl
data "anthropic_beta_tunnels" "routing" {}

locals {
  hostnames = [for t in data.anthropic_beta_tunnels.routing.items : t.domain]
}
```